**Channel scopes in Zoom Video Management**

The partner-built Zoom plugin in Anthropic's knowledge-work-plugins repository is a Claude plugin for planning, building and debugging Zoom integrations. Its oauth skill includes a reference file, `granular-scopes.md`, which pairs each Zoom API endpoint with the granular OAuth scopes listed for it.

For Zoom Video Management, the reference sorts endpoints into five groups: Channels, Permissions, Playlists, Videos and files. All of their scopes begin with `video_mgmt:`. Each one appears twice, once as a plain scope and once with `:admin` appended, and none has a `:master` variant.

Five channel endpoints follow the life of a channel. Create a channel is listed with `video_mgmt:write:channel`, Get channel details with `video_mgmt:read:channel`, List channels with `video_mgmt:read:list_channels`, Update channel with `video_mgmt:update:channel`, and Delete channel with `video_mgmt:delete:channel`. Adding the suffix gives the second form in every case, for example `video_mgmt:read:list_channels:admin`.

A sixth endpoint in the same group, Channel actions, has no scope named after it. It shares the pair listed for Update channel, `video_mgmt:update:channel` and `video_mgmt:update:channel:admin`.

Channel permissions form their own group of four endpoints, and their scope names do not contain the word "channel". List channel permissions uses `video_mgmt:read:list_permissions`, Create channel permissions uses `video_mgmt:write:permissions`, Update channel permissions uses `video_mgmt:update:permissions`, and Delete channel permissions uses `video_mgmt:delete:permissions`. These four are also listed in an `:admin` form, such as `video_mgmt:update:permissions:admin`.